Task budgets are a beta feature of the Claude developer platform, identified as `task-budgets-2026-03-13`. The Building blocks workshop README in `anthropics/cwc-workshops` describes them as the same idea as effort (the setting with levels such as `low` and `high`) applied to a whole agent loop. They have no program of their own in the code-along; a comment at the bottom of `05_effort.py` shows them.